To know when real customer traffic can begin, a platform that holds the bucket for Enterprise Frontier Safeguards (EFS) on Claude Platform looks inside that bucket, whether it is on Amazon S3 or Cloud Storage. After the test requests go out, a working setup produces new objects. The platform notes when the first one shows up and lets 10 minutes pass before sending real traffic. The objects to look for land under `slab/` or `safeguards-data/slab/`.